Every outgoing call from a ski resort's lift-status chatbot goes through a relay that stamps on the Google access token. The chatbot's TypeScript process holds no Google login, so its developer passed a function returning the word "placeholder" to keep the client happy.

The SDK client for Claude Models on Google Cloud (Anthropic managed) has a setting for requests that travel through a proxy that attaches the token. In TypeScript and PHP it's `skipAuth`. With it set, the client sends no `Authorization` header, leaving that to the proxy.

The placeholder function has to be deleted, because this setting can't be combined with the credential options, such as a token provider or a Google credentials object.

Python names it `skip_auth`, Go `SkipAuth`, Java `.skipAuth()`, C# `GoogleCloudClientOptions.SkipAuth`, and Rust `.auth(Auth::None)`. The `ant` CLI has no setting to skip authentication.